**Python, TypeScript, and Go workers and memory stores**

The Python, TypeScript, and Go workers for Claude Managed Agents handle memory stores when a session runs in a self-hosted sandbox. Once the session attaches its memory stores, the workers do two things: they download each store into the sandbox, and they sync changes back. Anthropic described this behavior in the Claude changelog entry of August 19, 2026.